Pricing for Claude Sonnet 4.6 (`claude-sonnet-4-6`) is quoted per MTok, meaning per million tokens. Input is billed at $3 / MTok and output at $15 / MTok, so an output token costs five times as much as an input token. The Batch API applies a 50% discount to input and output alike, which works out to $1.50 / MTok for input and $7.50 / MTok for output.